**Worked example: a navigation menu, its breakpoint and Claude.ai**

Suppose a developer needs a site navigation that adapts to narrower screens. The steps below draw on Anthropic's article "Build responsive web layouts" of October 10, 2025.

**Getting a starting point.** The developer opens Claude.ai, which the article presents as a browser-based interface that needs no installation and suits learning responsive patterns and generating boilerplate. One of the article's sample requests fits the job:

> "Build a navigation that collapses to hamburger menu under 768px"

According to Anthropic, a request like this returns working code with proper viewport meta tags, mobile-first CSS and semantic HTML structure. The result is a working example to be adapted to the project.

**Checking the number against the content.** The 768px in the request is a breakpoint, a viewport width at which styles change, and it is a common figure for tablets. The article argues that good breakpoints come from understanding the specific content and not only from generic device categories. If this menu's items wrap at 920px, it might need its breakpoint at 920px, although no device specification suggests that width.

**Considering the framework.** Should the project use Bootstrap or Tailwind utilities, the choice is more constrained. Those utilities speed up work with consistent breakpoint conventions and pre-tested patterns, yet they lock the developer into predefined widths that may not fit the design. The article's illustration is a tablet breakpoint that fires at 768px while the content needs adjusting at 850px. Customizing framework breakpoints usually means project-wide configuration changes, and these touch every responsive utility across the codebase, well beyond the one menu.